Moving real money leaves an agent no room for error, since it has to be correct on every action. That constraint guided the design of Rowan, the financial agent that personal finance app Rocket Money built on Claude. The company's VP of Product & AI, Aaron Dignan, put the target at 100% accuracy and tied it directly to the fact that Rocket Money works in finance.